# How to Manage a Skill and Its Versions from Go (Beta)

These steps use the beta skills methods of the Anthropic Go SDK. In the code, `client` is the SDK client, `ctx` is a `context.Context`, `skillID` and `version` are strings, and each params variable holds the type named in its step.

1. Create the skill with `anthropic.BetaSkillNewParams` (POST /v1/skills), and read it back with `anthropic.BetaSkillGetParams` (GET /v1/skills/{skill_id}). Either call yields `*anthropic.BetaSkill`.

```go
skill, err := client.Beta.Skills.New(ctx, newParams)
skill, err = client.Beta.Skills.Get(ctx, skillID, getParams)
```

2. Browse skills with `client.Beta.Skills.List` and `anthropic.BetaSkillListParams`. The GET /v1/skills request produces `*pagination.PageCursor[anthropic.BetaSkill]`.

3. Add a version by passing the skill ID and `anthropic.BetaSkillVersionNewParams`. This POST to /v1/skills/{skill_id}/versions returns `*anthropic.BetaSkillVersion`. Listing uses GET on that path with `anthropic.BetaSkillVersionListParams` and returns `*pagination.PageCursor[anthropic.BetaSkillVersion]`.

```go
v, err := client.Beta.Skills.Versions.New(ctx, skillID, versionNewParams)
page, err := client.Beta.Skills.Versions.List(ctx, skillID, versionListParams)
```

4. Switch the positional argument when addressing one version. `Versions.Get`, `Versions.Delete` and `Versions.Download` expect the `version` string after `ctx`, not the skill ID. `Get` takes `anthropic.BetaSkillVersionGetParams`, calls GET /v1/skills/{skill_id}/versions/{version} and returns `*anthropic.BetaSkillVersion`. `Download` takes `anthropic.BetaSkillVersionDownloadParams` and returns an untyped `*http.Response` from GET /v1/skills/{skill_id}/versions/{version}/content.

```go
v, err = client.Beta.Skills.Versions.Get(ctx, version, versionGetParams)
resp, err := client.Beta.Skills.Versions.Download(ctx, version, downloadParams)
```

5. To remove a version, call `Versions.Delete` with `anthropic.BetaSkillVersionDeleteParams`. It sends DELETE /v1/skills/{skill_id}/versions/{version} and returns `*anthropic.BetaDeletedSkillVersion`. To remove a skill, call `client.Beta.Skills.Delete` with `skillID` and `anthropic.BetaSkillDeleteParams`, which sends DELETE /v1/skills/{skill_id} and returns `*anthropic.BetaDeletedSkill`.